**Q: I've done plenty of SSE and always send `: keepalive` comments. Why won't that do for an MCP `events/stream` heartbeat?**

An SSE comment can't carry cursor state, and this heartbeat has to. In the MCP Events extension (SEP-3415, created 2026-10-05), the heartbeat on Streamable HTTP is an SSE `data:` frame holding a real notification:

```json
{"jsonrpc":"2.0","method":"notifications/events/heartbeat","params":{"cursor":"historyId_99850","_meta":{"io.modelcontextprotocol/subscriptionId":1}}}
```

Its `cursor` is the position the server has checked up to. That lets the client's persisted cursor, the opaque value it resumes from after a disconnect, move forward even during stretches when no events match the subscription. For event types that do not support replay, the heartbeat's `cursor` is `null`.